**Briefing: The Underwriting Co-Pilot at Pacific Community Ventures**

**Status.** When the Claude customer case study on Pacific Community Ventures (PCV) was written, this nonprofit lender's underwriting co-pilot was early work. Two months had been set aside for testing, and rollout was targeted for late September if all went well.

**Why it is being built.** Many PCV applicants have sparse financials and lack both a credit score and a banking history, so a conventional risk model would screen them out. Underwriters have judged these cases through hours of conversation, and without Claude an applicant might face three or four rounds of phone calls while evidence is gathered. PCV's question was whether AI could shorten this without bringing in the biases that community lenders exist to correct.

**Design.** The predictive credit risk model under construction is PCV's own machine learning classifier, not a large language model, and its only training data is PCV's historical inclusive lending data. A classifier reads only numbers. Under the plan, Claude will read applications through the API, extract the qualitative information underwriters depend on, and tag and quantify it as input for the classifier. Historical applications in the backlog come first, and every new application is to follow.

**Human role.** Chief Data Officer Sachi Shenoy said the co-pilot augments underwriters' decisions in a way that “never replaces the human.”

**Hoped-for results.** CEO and President Bulbul Gupta hopes for faster decisions “to get to yes,” more underwriter time for trust-building and community outreach, and quicker deployment of affordable capital. Gupta described it as “a rare competitive advantage our field needs to compete with much larger venture backed fintechs who offer higher rates.”